`result.error.type: "timeout_error"` means that a dynamic workflow run in Claude Managed Agents (beta) outlived its lifetime. The lifetime is 24 hours by default. The agent that starts the run can choose a shorter one, but client code has no way to set it. Paused runs are exposed to this error as well, since a pause (at the session's budget, for example) might not stop the lifetime from passing.